The most loyal customers of a houseplant-subscription agent are the ones missing from its spreadsheet export. Recent sign-ups are all present, while people who joined at launch never appear. The export script makes one list request and writes out whatever comes back.

Pagination explains the gap. The agent runs on Claude Managed Agents (beta), with one vault, a collection of third-party credentials, per customer. Lists of vaults and lists of credentials are paginated and sorted newest first. A single request returns the first page, which holds the most recently created records, and the launch-day vaults sit on the last pages.

The fix is to keep fetching pages until none remain, and to do the same when listing the credentials in a vault. If the export should also cover retired customers, the script passes `include_archived=true`, since archived records are excluded by default.